Re-read the Activity Feed and allow 15 days, the span the daily re-read reaches, before you store and flag a stand-in record, or placeholder; a first run skips the wait and stores it immediately, unreviewed. In the Compliance API's daily Security posture check, this handling belongs to two cases. One is an `attestation` in the response with no stored activity or only activities older than `attested_at` (row 10). The other is a `failed` status with a `null` `current_value` where the newest stored activity is missing or is not `control_failed` (row 11).